The battlecard format in the competitive-brief skill of Anthropic's marketing plugin, a one-page competitor reference for sales and marketing teams, begins with two sections. The Header carries the competitor's name and logo, the date the card was last updated, and the competitive win rate if that is tracked. The Quick Overview follows with a one-sentence statement of what the competitor does, its target customer, a summary of its pricing model and its key recent developments.